Aliases and pinned snapshots are two terms that come up alongside model IDs when naming a Claude model on Claude Platform. Knowing a single identifier, such as `claude-fable-5` for Claude Fable 5 on the Claude API, does not by itself explain how those three concepts work. Anthropic explains them at platform.claude.com/docs/en/about-claude/models/model-ids-and-versions, on a documentation page named "Model IDs and versioning".